Rosa, a technical writer, often steps back to earlier messages in Claude Code while drafting guides. She would like the letter `o` to choose the highlighted message in the rewind menu, and she wants every other list in the app left exactly as it is.

A binding in the `Select` context would reach generic lists too. The right place is the `MessageSelector` context, which has no actions of its own and changes a key for the rewind menu's message list alone. She runs `/keybindings` to open `~/.claude/keybindings.json` and binds the Select action `select:accept` there:

```json
{
  "bindings": [
    {
      "context": "MessageSelector",
      "bindings": {
        "o": "select:accept"
      }
    }
  ]
}
```

The change applies without restarting Claude Code. Before v2.1.283, this list used its own actions instead, such as `messageSelector:select`.